A Safety Notice object, as returned by Anthropic's Safety Cases API (beta, part of the Compliance API), has eight fields:

- `type`: `compliance_review_notice`
- `id`: for example `rvn_01Jt5Yw2MnQx8VbK4zRcHd6F`
- `organization_id`
- `case_ids`: for example `["rvc_01Hq3Zt8KpWv5NcR2yLbXs7D"]`
- `kind`: for example `{"type": "response_requested"}`
- `created_at`
- `message`
- `respond_by`

The object represents one message from Anthropic about Safety Cases or the organization. A Safety Notice file carries the same fields with two changes: `type` and `organization_id` are left out, and `schema_version` is added.